**Q: My extraction pipeline makes Claude call one specific tool every time. Any risk on `claude-opus-5-6`?**

There is. What you describe is forced tool use, meaning the request requires a tool call instead of leaving that choice to the model. On Claude Opus 5.6, forced tool use is one of the request settings that can return a 400 error, so check the pipeline before you switch models.

The settings that can trigger this error are covered under "Request requirements" in the Claude Opus 5.6 migration guide: https://platform.claude.com/docs/en/models/opus-5-6/migration-guide#request-requirements. Prefill and sampling parameters appear there too. You can also ask Claude to report what would break in your project without changing any files:

```text
/claude-api list what breaks moving to claude-opus-5-6. Don’t edit code.
```